**Requiring a reviewer who didn't write the change**

A team may want a second pair of eyes on every pull request, yet Claude Approvals can let an author with write access fill a required seat. To prevent that, edit the rule in `.claude/approvals.yml` so that its set of approvers leaves the authors out:

```yaml
verdict: { claude: comments, seats: [{ count: 1, from: [humans, "!pr/authors"] }] }
```

The mechanism is general: any account is kept out of a `seats` set by listing it with `"!"` in front. For authors, the item to list is `"!pr/authors"`.